**I figured the GitHub token was only used once, to clone the repo at startup. So my usual all-access token should be harmless, right?**

That assumption is wrong for Claude Managed Agents (beta). When a session mounts a GitHub repository, code running in the sandbox can use the repository's token to fetch from that repository and push to it for the whole session, long after startup.

Create a fine-grained token instead, carrying the minimum permissions the work requires. Decide on write access by asking whether the agent must push. An agent that commits fixes to the repository needs it, and an agent that reads code to answer questions should not have it.